**Getting a 400 on `2026-10-21`. The top-level text in my user message has no citations. Only the text inside my `search_result` blocks does. Why the rejection?**

The nested text is the cause. Claude API version `2026-10-21` introduced a Messages API rule about `citations`, the array that a `text` block can carry. In a `user` message, a `text` block whose `citations` array is non-empty returns a 400 error.

That rule covers two positions: a `text` block placed directly in the `user` message, and a `text` block inside a `search_result` block in that message. Wrapping the text in a `search_result` block gives it no exemption. Go through each `search_result` block in your user turns and make sure none of its `text` blocks sends a non-empty `citations` array.